**Special cases for the Linked billing user profile**

The user profile that a developer creates for Linked billing, a Claude API beta, differs from the usual one in two cases. The first is a developer who has a profile for each person. The second is a developer who resells API access. A user profile is the record in the developer's organization that represents a customer, and its ID on a request tells Anthropic whom to bill. Either case changes which profile gets created.